On Monday, a product manager at a fintech company has to show executives a rough prototype of a new feature and hand out a one-page summary. He has no design training, and both designers on his team are booked for the month. He wonders whether he can make something presentable himself.

Anthropic says he can, with Claude Design. The company's claim is that "you don't need to be a designer to build a polished, on-brand deck, one-pager or prototype." Both of his deliverables are on that list. The on-brand part rests on one setup step, importing the company's design system into Claude Design, which Anthropic says makes every output follow the company's brand guidelines. He can see that step in Anthropic's on-demand webinar "Getting Started with Claude Design", and organizations with Claude Enterprise already have the product.